A DevOps engineer at a game studio has AWS credentials in her shell and wants a one-off command that produces a Verification Portal link for a partner's user profile. The studio uses Claude Platform on AWS.

She calls the Create Enrollment URL endpoint of the beta User Profiles API. The request is signed with SigV4 through curl's `--aws-sigv4` option, and it carries the session token and the workspace ID as headers:

```bash
curl https://aws-external-anthropic.$AWS_REGION.api.aws/v1/user_profiles/$USER_PROFILE_ID/enrollment_url \
    -X POST \
    -H 'anthropic-version: 2026-10-21' \
    --aws-sigv4 "aws:amz:$AWS_REGION:aws-external-anthropic" \
    --user "$AWS_ACCESS_KEY_ID:$AWS_SECRET_ACCESS_KEY" \
    -H "x-amz-security-token: $AWS_SESSION_TOKEN" \
    -H "anthropic-workspace-id: $ANTHROPIC_AWS_WORKSPACE_ID"
```

`$USER_PROFILE_ID` holds the partner's `uprof_...` ID, and `$AWS_REGION` appears in both the host name and the signing string. The response contains a `url` to send to the partner, valid until `expires_at`. On the Claude API, an action URL is created instead.